**Q: We've got the CEO, CSO and CIO on board with our pharma AI rollout. Executive sign-off is what decides whether the tools succeed, isn't it?**

Not according to Anthropic's Enterprise AI Transformation Guide for Life Sciences. The guide does count executive, scientific and IT leaders among the people whose support is needed, but it says bench scientists, bioinformaticians and regulatory specialists are the ones "who will ultimately decide whether AI tools succeed or fail." It lists those three groups as members of the stakeholder coalition, alongside senior leadership and the compliance and quality teams. By the guide's standard, a rollout that has only senior sponsors is still missing the support of the people who determine the outcome.